One codebase, many clouds: a vendor of restaurant-inventory assistants wants a single model choice that works wherever a client hosts. The assistant must shorten long stocktaking chats and still reuse Claude's recent reasoning.

Compaction with preserved thinking handles the shortening. An API-written summary replaces old messages, and thinking blocks in the turns kept after it can stay valid. The feature is in beta on the Messages API, and its model list varies by platform.

Three models appear on every list: Claude Opus 5.5, Claude Sonnet 5.5, and Claude Haiku 5.5. They are supported on the Claude API, Amazon Bedrock, Claude Platform on AWS, Claude Models on Google Cloud (Google managed), and Microsoft Foundry hosted on Anthropic or on Azure. The vendor standardizes on `claude-opus-5-5`, `claude-sonnet-5-5`, or `claude-haiku-5-5` and sends the `compact-2026-09-04` beta header.